**Code review: a wrapper class around the MCP Python SDK session**

*Under review:* `mcp_client.py`, modeled on the example project in the Claude Academy course on Claude with Google Cloud's Vertex AI. It connects a Python application to a Model Context Protocol (MCP) server.

```python
async def list_tools(self) -> list[types.Tool]:
    result = await self.session().list_tools()
    return result.tools

async def call_tool(
    self, tool_name: str, tool_input: dict
) -> types.CallToolResult | None:
    return await self.session().call_tool(tool_name, tool_input)
```

**Structure.** The file separates two things correctly. The Client Session, supplied by the MCP Python SDK, is the real connection to the server. `MCPClient` is the project's own class, and it exists to make that session easier to work with.

**Is the wrapper needed?** A reviewer asked this because each method is so short. The wrapper should stay. The SDK's client session needs its resources cleaned up when the application is done with it, and the custom class takes care of connection management and cleanup automatically.

**`list_tools`.** The method awaits the session's built-in `list_tools` function and returns `result.tools` rather than the whole result, which matches the annotation `list[types.Tool]`.

**`call_tool`.** The tool name and the input parameters that Claude provided go straight to the session's `call_tool`. Callers should note the annotation `types.CallToolResult | None`.

**Usage.** The class is entered as an async context manager, with the server's command and arguments passed in. The test harness does this properly:

```python
async with MCPClient(
    command="uv", args=["run", "mcp_server.py"]
) as client:
    result = await client.list_tools()
    print(result)
```

Approved.